**I keep telling Claude Sonnet 5.5 in my prompt to think less on simple requests, and it's hit or miss. Do I just need stronger wording?**

Lower the effort setting instead. On Claude Sonnet 5.5, a prompt doesn't reliably reduce adaptive thinking, the mode in which Claude decides per request whether and how long to reason. Claude Fable 5.2 and Claude Haiku 5.5 behave the same way, so on all three models a lower effort level is how you get less thinking.

To see what the change did, run the same requests before and after, and compare `thinking_tokens` in the response usage:

```json
{
  "usage": {
    "output_tokens": 505,
    "output_tokens_details": {
      "thinking_tokens": 163
    }
  }
}
```

Compare answer quality too, because less thinking can lower it on tasks that need reasoning.